Retiring a little-used plugin in Claude Enterprise involves two separate questions, each with its own interface. How much members use the plugin and its skills is a usage question, and the Analytics APIs answer it. Acting on the plugin is a management task: listing it, changing who can use it, switching the served version, downloading its files, publishing an update, or checking a marketplace. All of those tasks belong to the Plugins API.